**The smallest build for a throwaway test rig**

A game studio generates balance simulations on disposable test machines that are wiped after every run. The simulation functions are installed on those machines, Anthropic's managed environment does not suit the setup, and the engineer wants to write as little plumbing as possible.

Client-side direct execution suits this case. It is a self-built version of programmatic tool calling: Claude receives a code execution tool with a description of the available functions, and the studio's application runs the returned code locally.

Three conditions point to this approach, and the studio meets them:

- The application can safely run arbitrary code.
- The smallest implementation is wanted.
- Anthropic's managed offering does not fit the need.

The first condition matters because this approach runs untrusted code with no sandbox. Where security is critical, self-managed sandboxed execution is the alternative.